**Deciding where the model does its work**

Tomás maintains several agents for a game studio, including one that triages bug reports and one that drafts patch notes. While documenting their configuration, he gets a question from a new teammate: can they pick the place where the model runs, and is that choice made for a whole agent or for an individual run?

In Claude Managed Agents, the setting is `inference_geo`. It chooses where inference runs, inference being the model's work of processing a request and producing a response. Anthropic's changelog of August 7, 2026 says it can be set per agent or per session, so both options are available. Tomás can set `inference_geo` on the bug triage agent itself, or he can set it on a single session when the choice concerns only that session.